**Is there anything in the Claude marketplace for getting our clients' Square sales into their accounting software? We're a small bookkeeping practice.**

Yes. NumbersGame MCP Square, also called Numbers Game – Square, is a plugin listed in the Claude marketplace for accounting firms. It lets a firm book each client's Square point-of-sale activity into that client's own books from Claude, and it works with two ledgers: QuickBooks Online and Xero. Its listing sums it up as "Book your clients' Square sales into their books". Beyond booking sales, the plugin also lets the firm manage the client's Square invoices and subscriptions. Using it requires a Numbers Game account with the Square connector switched on, and a Square account connected to a company.